Meeting the Zoom Video SDK's requirement to run client-side takes different work in the two Vue-based setups. For a Vue single-page app (SPA), no special handling is needed. For Nuxt 3, the app has two options: a plugin whose file name ends in `.client.ts`, such as `plugins/videosdk.client.ts`, or the `<ClientOnly>` component. Both recommendations come from the framework-integrations guide in the partner-built Zoom plugin in Anthropic's knowledge-work-plugins repository.